**Q: I'm new to the Claude for Manufacturing plugin. For pricing, is it enough to tell setup that our finance lead knows the rates?**

That isn't what setup records. Step 10 of the `onboarding` skill captures the commercial rates themselves: labor rate, burden rate, margin rules and downtime cost per hour. It asks for the actual values, not a pointer to the person who holds them. The purpose is that two other skills, `quote-build` and `daily-production-report`, can price without asking again. Step 10 describes how onboarding applies the rule, while the full rule for handling these values lives in the plugin's `shared/secret-config.md` file.